Ferry timetable changes are handled by an agent whose Claude Managed Agents sessions are opened by a ticketing team, while a C# worker owned by another team answers the tool calls. The worker's author keeps a hand-edited list of which sessions let the agent run on during open calls.

The list is unnecessary. Session responses carry an `async_tools` field: `{"type": "enabled"}` means the agent can keep working while calls run, and `{"type": "disabled"}` means it waits for results. Code that handles a session it didn't create should check this field, because async tools change how the client must answer calls. The value can't change through a session update.

There is one exception. A self-hosted Claude Managed Agents server leaves the field out, and reading it there throws an error in the C#, Java and PHP SDKs, so the worker should skip the read when connected to such a server.